**Q: Preferred-tier Claude service partners. Names?**

The Preferred partners shown on the Claude marketplace's Service partners page include Aivar Innovations Private Limited, Bounteous, Caylent, CI&T, Classmethod and Entelect. Preferred is one of the three tiers, alongside Global Premier and Select, in that directory of certified experts who help organizations roll out Claude. Classmethod's entry also carries a Reseller label next to its Preferred label. These six names are a small part of the directory, which lists 420 partners across all of its tiers.